One researcher keeps troubleshooting and never reconsiders the plan. Another strategizes brilliantly but does not get into the hands-on work. A third does change between execution and evaluation, but at random rather than by deliberate choice. With execution called Level 1 and strategic evaluation called Level 2, these patterns are labelled "Stuck in Level 1", "Only Level 2" and "No rhythm", the three common failure modes listed by Decision Tree Navigation, a skill in Anthropic's bio-research plugin.